### One request or one per model?

*We run several Claude models. For a seven-day, per-day comparison I was going to loop over model names and hit the usage report once for each. Is there a shorter route?*

A single request does it. Add `group_by[]=model` and the legacy Usage and Cost API's usage endpoint splits the results by model, while `bucket_width=1d` gives one bucket per day. In cURL, for the week starting January 1, 2025:

```bash
curl "https://api.anthropic.com/v1/organizations/usage_report/messages?\
starting_at=2025-01-01T00:00:00Z&\
ending_at=2025-01-08T00:00:00Z&\
group_by[]=model&\
bucket_width=1d" \
  -H "anthropic-version: 2026-10-21" \
  -H "x-api-key: $ANTHROPIC_ADMIN_KEY"
```

`$ANTHROPIC_ADMIN_KEY` holds an Admin API key for your Claude Console organization. For an integration you're starting from scratch, use the Usage and Cost Analytics API, which is in beta.